**Q: Is Cortex the part of Netomi's product where a brand's own staff steer the AI?**

Yes. Cortex is the Claude-powered interface in ADX Studio, Netomi's Agentic Digital Experience product, and it is what digital teams use to set their objectives. Netomi President Justin Wexler described three things teams do there. They direct the intelligence behind the site, they explore how it behaves in different circumstances, and they refine their priorities over time. He presented this as part of a changed role, in which teams define what the brand stands for, what it wants to achieve, and which trade-offs it will accept.